Writing patches from scratch takes developer time, and Checkmarx's listing on the Claude Marketplace describes a way to spend less of it. Once a vulnerability has been prioritized, an agent in the application security platform converts it into a fix that is ready to be reviewed. That Claude-powered agent is Checkmarx Remediation Assist.